**Handling score drift between measurement days**

The same code can score a few points higher or lower on an eval from one measurement day to another, and such drift is common. For a Claude-powered app being improved round by round against a fixed eval, an old baseline number is therefore an unreliable yardstick once time has passed or the environment has changed. The remedy is to score a version lacking the proposed change next to the candidate, and to keep or reject the candidate by comparing those two results. That companion run is the no-change control.